No separate verification run backed the rewrite of an articles service from AngularJS 1.5 into React and TypeScript; only the build step checked it. That check covered 166 tests and 29 comparisons with recorded API responses, of which 23 matched, 6 differed in ways approved as deliberate, and none differed without explanation. The work came from the code-modernization plugin for Claude Code in its trial on AngularJS RealWorld, where it also identified 79 rules, including 5 critical ones.